A platform engineer keeps custom hooks and settings in his team's repository. He wants to know whether a security scan runs in some sealed environment where none of that applies, or whether his configuration will be active during it.

With the Claude Security plugin for Claude Code, the configuration is active. According to the plugin's security policy, both a scan and a fix run in the user's Claude Code session, under the user's permissions, and the plugin adds no isolation layer of its own. The repository's `.git/config`, its `.claude/` settings and hooks, and everything else the session loads from that directory apply as usual. His hooks behave as they would in any other session in that directory, which is why the policy treats the scanned code as trusted.